**`workspace.git_worktree` and `workspace.repo` in the Claude Code status line JSON**

`workspace.git_worktree` and `workspace.repo` are optional git fields in the JSON that Claude Code passes to a status line script. The first holds the worktree name and appears only when the current directory is inside a linked git worktree. The second holds `host`, `owner` and `name`, and appears only inside a git repository that has an `origin` remote configured.

```json
"git_worktree": "feature-xyz",
"repo": {
  "host": "github.com",
  "owner": "anthropics",
  "name": "claude-code"
}
```